**My understanding is that the activity events in the Claude Compliance API include the Claude Platform as well as Claude Enterprise. Correct? And what counts as an event?**

That understanding is correct. Activity events available through the Claude Compliance API span both Claude Enterprise and the Claude Platform. Anthropic lists three things that they cover: logins, admin actions and configuration changes. These events are one of two kinds of data that the API exposes programmatically. The second kind, conversation content (chats, uploaded files and projects), is described as coming from Claude Enterprise, so the two data types differ in which products they draw from.